`trigger`, `keep` and `clear_at_least` are all written as objects with a `type` and a `value` inside a `clear_tool_uses_20250919` edit. `exclude_tools` differs: it is a plain list of tool names. The edit configures tool result clearing in the Claude API's context editing beta (header `context-management-2025-06-27`), shown here as the Python SDK argument:

```python
context_management={
    "edits": [
        {
            "type": "clear_tool_uses_20250919",
            "trigger": {"type": "input_tokens", "value": 30000},
            "keep": {"type": "tool_uses", "value": 3},
            "clear_at_least": {"type": "input_tokens", "value": 5000},
            "exclude_tools": ["web_search"],
        }
    ]
}
```